**Two complaints about my product-tagging job: the output shape drifts, and it burns more tokens than I'd like. Is there one Claude setting that handles both?**

Those are two problems, and Claude Platform has a separate response-control feature for each. For the shape, use structured outputs: you supply a JSON schema, and Claude's response follows it. For token use, look at effort, which sets how many tokens Claude spends on a response.

Effort is a trade between thoroughness and token efficiency, so spending fewer tokens means accepting a less thorough response. In your tagging job, the schema would define the fields each result contains, while effort would govern how many tokens Claude puts into producing that result.